An animal shelter's adoption-matching site runs on an older Claude model, and the volunteer who maintains it has Saturday free. She wants a risk report first, then the upgrade, then prompt cleanup, and perhaps a new tool for foster families.

Claude can help through four `/claude-api` prompts for Claude Sonnet 5.6. This one reports what would break and tells Claude to leave the code alone:

```text
/claude-api list what breaks moving to claude-sonnet-5-6. Don’t edit code.
```

This one migrates the existing project:

```text
/claude-api migrate this project to claude-sonnet-5-6
```

The third revises prompts and limits fixes to behavior that she confirms:

```text
/claude-api update this project’s prompts for claude-sonnet-5-6. Only fix behavior that I confirm.
```

For the foster tool, she starts fresh:

```text
/claude-api build a small app that uses claude-sonnet-5-6
```

Each prompt begins with `/claude-api` and names the model by its Claude API ID, `claude-sonnet-5-6`.